**Which Claude models have the longest runway?**

*Terse one: furthest-out retirement dates among current Claude models?*

On Anthropic-operated platforms such as the Claude API, these four Active models lead:

| Model | Tentative retirement |
| --- | --- |
| `claude-opus-5-6` | Not sooner than December 21, 2027 |
| `claude-sonnet-5-6` | Not sooner than December 21, 2027 |
| `claude-fable-5-2` | Not sooner than November 9, 2027 |
| `claude-mythos-5-2` | Not sooner than November 9, 2027 |

Read these as earliest possible dates rather than scheduled shutdowns. An Active model, one that is fully supported and recommended, carries no deprecation date, only a tentative "not sooner than" date. Amazon Bedrock and Claude Models on Google Cloud (Google managed) are partner-operated and set their own schedules, so dates can differ there.